`AllowClaudePlatformOnAWSCrypto` is the statement in the sample customer-managed encryption key (CMEK) policy for Claude Platform on AWS that permits `kms:Encrypt`, `kms:Decrypt`, and `kms:GenerateDataKey`. It carries two conditions, one matching the compartment ID in the encryption context against an array and one matching the source ARN against workspaces in your account:

```json
"Action": ["kms:Encrypt", "kms:Decrypt", "kms:GenerateDataKey"],
"Resource": "*",
"Condition": {
  "StringEquals": {
    "kms:EncryptionContext:anthropic:compartment_uuid": ["<COMPARTMENT_UUID>"]
  },
  "ArnLike": {
    "aws:SourceArn": "arn:aws:aws-external-anthropic:*:<AWS_ACCOUNT_ID>:workspace/*"
  }
}
```